# Decision guide: what to show after `app.sendMessage` in an MCP App

When a view (one rendered instance of an MCP App's UI in Claude) sends Claude a message, the call ends in one of three ways. This TypeScript pattern, using the MCP Apps SDK and a view with `<button id="plan">` and an element with `id="status"`, separates them.

```ts
import { App } from "@modelcontextprotocol/ext-apps";

const app = new App({ name: "Shopping list", version: "1.0.0" });
await app.connect();

const status = document.querySelector("#status");

document.querySelector("#plan")?.addEventListener("click", async () => {
  let message = "Continue in the conversation.";
  try {
    const { isError } = await app.sendMessage({
      role: "user",
      content: [{ type: "text", text: "Plan three dinners from this shopping list: milk, eggs, rice, and spinach." }]
    });
    if (isError) message = "Claude didn't take the request.";
  } catch {
    message = "The request couldn't be confirmed.";
  }
  if (status) status.textContent = message;
});
```

**Did the result have `isError: true`?** Then consider the message not accepted, and say so: "Claude didn't take the request." A malformed request is one way to end up here.

**Did the promise reject?** Report uncertainty with "The request couldn't be confirmed." A rejection happens when the SDK gives up waiting, after 60 seconds by default, and Claude can still have the message beyond that time. Telling the user that nothing was sent could be untrue. A malformed request can also land in this branch.

**Did the result come back without an error?** Show "Continue in the conversation." Claude acts only with the user's agreement, and this result can arrive before that agreement is given. It reveals nothing about the user's choice and isn't evidence that Claude read the message.